**An IP address stands in for DNS in `closed` sandboxes**

Without DNS, a sandbox cannot turn its server's name into an address, so you supply the address yourself when self-hosted Claude Managed Agents runs with `egress.mode: closed` on Kubernetes. It belongs in `cma-values.yaml`, where `10.96.0.20` is a placeholder:

```yaml
egress:
  closed:
    hosts:
      - name: cma-server.cma-server.svc
        address: 10.96.0.20   # your server's address
```

After the server install, get the real value from `kubectl -n cma-server get svc cma-server -o jsonpath='{.spec.clusterIP}'`. Installs whose server values file has `earlierNames: true` call the Service `cma-onprem`, and both the command and `name` must then use that name.